After a Zoom Doc is created over MCP, the minimum to count on from a client is the ID of the new file, while a direct Docs link often appears in practice. For this reason the partner-built Zoom plugin's zoom-mcp skill, in Anthropic's knowledge-work-plugins repository, says to always parse the response that the MCP client actually delivers. The fields it records for a successful call are `file_id` and `file_link`, returned by `create_file_with_content`.